A flashcard generator for language-exam students processes uploaded word lists on eight threads. To be cautious, its author put a lock around every Claude call, so the threads now take turns. A planned change will also split work across forked child processes.

The lock around the client is unnecessary. Instances of `Anthropic::Client` in the Anthropic Ruby SDK are threadsafe, so all eight threads can call the same object.

Two limits apply. First, forking is conditional: a client is fork-safe only while it has no in-flight HTTP requests, so the generator should let outstanding calls finish before it forks. Second, the guarantee covers the client alone. Unless otherwise specified, the SDK's other classes have no locks protecting their underlying data structure. If several threads share and modify some other SDK object, the author has to coordinate that access.